**A single group's setting can keep a plugin out of a Claude Tag Bundle**

It takes just one group of members with its own installation setting for a plugin to stop that plugin from being added to a Bundle. Content scanning that withholds the plugin has the same effect. So does switching skills off for the organization in claude.ai, except for the plugins Anthropic publishes for Claude Tag, which are exempt from that rule. In each case Update Bundle Plugins (Claude Tag API, beta, Claude Enterprise only) answers `400`, and the error is `plugin_not_available`.